Dmitri administers Claude Enterprise for a publishing house. He is scripting a pre-release check of the company's zipped plugin collection and reaches for an Admin API key that already exists, one with the `read:org_audit` scope.

That key is the wrong one. Validate Plugin Marketplace Archive (`POST /v1/organizations/plugin_marketplaces/validate_archive`), the Plugins API endpoint that tests whether a zipped plugin marketplace would synchronize into claude.ai, accepts an Admin API key with either the `read:plugins` or the `write:plugins` scope. Neither `read:org_audit` nor `read:compliance_org_data` grants access. Since `read:plugins` is enough, Dmitri's script does not need the write scope. He sends the key in this header:

```bash
-H "Authorization: Bearer $ANTHROPIC_API_KEY"
```

No scope helps outside Claude Enterprise: the Plugins API is unavailable to Claude Platform (Claude Console) organizations and to organizations with HIPAA readiness enabled.